Data security was the biggest hesitation about using AI for half of the small business owners Anthropic surveyed, according to the company. The survey took place on the spring leg of the Claude SMB Tour, which reached more than 1,000 owners in 10 cities. Anthropic published the figure alongside the fall release of Claude for Small Business, the update that included 43 workflows and 27 new integrations with tools small businesses already use.